**Q: Quickest end-to-end test for the claude-quickstarts Daytona setup?**

Create a session and watch the orchestrator's output. From the `daytona` directory of the anthropics/claude-quickstarts demo, read the agent and environment IDs from the lockfile, then create a session whose initial event is a `user.message`:

```sh
lock=../webhook-demo/claude-lock.json
agent=$(jq -r '.resources["./agents/webhook-demo.md"].id' "$lock")
environment=$(jq -r '.resources["./environments/webhook-demo.yaml"].id' "$lock")
ant beta:sessions create --agent "$agent" --environment-id "$environment" \
  --initial-event '{type: user.message, content: [{type: text, text: "Which tools do you have? Try each one."}]}'
```

The uvicorn process serving `daytona_webhook.py` then prints a line of this form, showing that a Daytona sandbox was created for the session:

```
[webhook] work=... session=... sandbox=... (created)
```